# Model coverage table for the browser use tool

Support for Claude's browser use tool (`browser_toolset_20260801`, which lets Claude operate a browser that your application runs) depends on both model and platform. You reach it through the Messages API. Claude Managed Agents does not offer it.

Group A below covers four platforms with an identical list of 14 models: the Claude API, Claude Models on Google Cloud (Anthropic managed), Claude Models on Google Cloud (Google managed) and Microsoft Foundry (hosted on Anthropic). The Amazon Bedrock column shows its Messages API, with 10 models.

| Model | Group A | Amazon Bedrock |
| --- | --- | --- |
| Claude Fable 5.2 | Yes | No |
| Claude Fable 5.1 | Yes | Yes |
| Claude Fable 5 | Yes | Yes |
| Claude Mythos 5.2 | Yes | No |
| Claude Mythos 5.1 | Yes | Yes |
| Claude Mythos 5 | Yes | Yes |
| Claude Opus 5.6 | Yes | No |
| Claude Opus 5.5 | Yes | Yes |
| Claude Opus 5 | Yes | Yes |
| Claude Opus 4.8 | Yes | Yes |
| Claude Sonnet 5.6 | Yes | No |
| Claude Sonnet 5.5 | Yes | Yes |
| Claude Sonnet 5 | Yes | Yes |
| Claude Haiku 5.5 | Yes | Yes |

Amazon Bedrock (bedrock-runtime), Claude Platform on AWS and Microsoft Foundry (hosted on Azure) are not in this table; each keeps a separate list.

Model choice barely moves the fixed overhead. Declaring the toolset with its default members adds roughly 6,600 input tokens to a request, for the member tool definitions and the tool use system prompt. Claude Sonnet 5 sits at about 6,670, and the other supported models at about 6,610.